**Q: For unclean hands, isn't it enough to show the plaintiff behaved badly in general? I'm using the claim-chart skill from Anthropic's claude-for-legal repository.**

Not under that skill's baseline. General bad behavior doesn't satisfy it, because the plaintiff's conduct must be directly related to the subject of the claim. The element templates in the litigation-legal plugin classify unclean hands as an equitable defense and give it three elements:

1. Inequitable or wrongful conduct by the plaintiff.
2. Conduct directly related to the subject of the claim.
3. Prejudice to the defendant.

The party raising an affirmative defense generally must prove its elements, so the chart should map evidence to all three. The list is a baseline, and the jurisdiction's controlling pattern instruction or statute governs.